**Losing group membership in the middle of a session**

A developer using the Claude apps gateway may suddenly be routed to an upstream open to everyone, or hit the `400` "you aren't in a group that can use this gateway" error where all upstreams carry `groups` lists (Claude Code v2.1.314 or newer on all replicas). One cause is the token refresh: groups are read afresh each time, and a refresh in which the identity provider sends none leaves the developer in no group. Those two outcomes apply when `oidc.allowed_groups` is unset; if it is set, the session ends instead.